A forum-moderation tool reads the text of every Claude response the moment it arrives, assuming an answer is always there. It also contains retry logic that a former teammate wrote during a preview period. Aisha, who inherited the code, is moving it to a newer model and wants declined requests handled deliberately.

The `claude-api` skill's `migrate` subcommand includes refusal handling, in two parts. It adds a check for this value before the code reads response content:

```text
stop_reason: "refusal"
```

It also updates fallback code that was written against earlier preview shapes, which applies to the teammate's old logic.

Aisha starts the migration in Claude Code, where the skill is bundled:

```text
/claude-api migrate everything under src/ to the latest Claude Opus model
```